Mei contributes to her company's web shop and wants Claude to answer comments in its GitHub repository. She can push code, but she cannot change the repository's settings, and she wonders whether some installation route avoids that limit.

There are two ways to set up the Claude Code GitHub Action, which runs Claude Code in a repository's workflows, and both require admin access to the repository. Mei needs that access, or someone who has it must do the setup.

The admin can choose quick setup, which means running this command from Claude Code:

```text
/install-github-app
```

The command sets up the authentication secret and the workflow files. The alternative is manual setup, where the admin installs the Claude GitHub App, adds the secret, and copies the workflow file into the repository by hand.